**Why don't timestamps match between a Safety Case file and the API?**

*Same case `id`, different times. I expected the bucket file to mirror the API exactly.*

The formats handle time differently. Anthropic's Safety Cases API (beta, part of the Compliance API) reports fractions of a second, as in `2026-11-23T18:42:07.106255Z`. A Safety Case file, which Anthropic writes to a bucket in your cloud account, uses whole seconds, and its `created_at` can be slightly earlier. `updated_at` also moves on different events. In the API, it additionally changes when a Safety Notice, a message from Anthropic, names the Safety Case. In the file, it changes solely when Anthropic writes that file. An exact equality check across the two can therefore fail for the same case.